**I'm reconciling invoices. If a reply is cut off by `linked_organization_billing_unavailable`, does the cost of the partial text fall back on us as the app owner?**

It doesn't fall on you or on the customer. Under linked billing (Claude Platform OAuth, beta), your app's Claude API requests are charged to the customer's organization, and this error can stop a reply midway, usually because that organization's credit ran out. Nobody is charged for the reply that was cut. The request may not be entirely free, though. Any step it had already finished is paid for by the customer. For example, if Claude completed a turn before a web search and the cut came later, the customer pays for that completed turn.